**Q: If I hook Claude up to Modal, it gets access to everything I have there, and the compute shows up on my Claude bill, right?**

Neither part is right. With the Modal connector, everything Claude does is limited to the Modal workspace and the environments that you authorize when you sign in. Anything you leave out at sign-in stays outside its reach. Billing goes to Modal: usage is charged to that authorized workspace. If Claude runs code on a GPU or starts a Sandbox through the connector, the cost lands on the Modal workspace you chose, so pick the workspace and environments with that in mind.